A developer of an invoice-processing tool keeps one object called "bot" that holds both the instructions for Claude and the state of today's batch. Teammates can never tell whether "the bot" means the setup or the job that is currently running.

Claude Managed Agents (beta) gives those two things separate names. An **agent** is the definition: the model, the system prompt, the tools, the MCP servers and the skills. A **session** is a running instance of an agent within an environment (the configuration for where sessions run), and it performs a specific task and generates outputs.

Her model choice, her invoice-handling instructions and her tool list therefore belong to the agent. Working through today's batch is a session. She creates the agent first, for example with `client.beta.agents.create` in the Python SDK, and starts a session when there is a task to carry out.